**We're on Amazon Bedrock. Is multiagent limited to certain models there, or is something else restricted?**

The restriction is on configuration, not on the model list. Claude Managed Agents multiagent orchestration is in beta on Amazon Bedrock for all models, but two things are unavailable:

* The `multiagent_20261001` type. The agent's `multiagent` block takes only `coordinator`.
* Advisor models, which an agent would otherwise consult mid-turn for guidance.

What remains is delegation to subagents that you list. Workflow runs and subagents that the agent defines itself need `multiagent_20261001`, so they're out of reach on Bedrock too. The `coordinator` type does support an advisor elsewhere, which makes the second limit easy to miss. The Claude API, Claude Platform on AWS and Claude Models on Google Cloud (Anthropic managed) don't carry this limitation.